"We never used anything called Azure AI Foundry," says an engineer at a property management company, reading an error from the tenant help desk bot. The bot calls Claude through Microsoft Foundry, and the engineer has just added a list of backup models for declined requests. The response is a 400 `invalid_request_error`:

```text
The `fallbacks` parameter is not supported for Azure AI Foundry requests.
```

The message does refer to Microsoft Foundry; it uses another name for the same platform. The `fallbacks` parameter belongs to server-side fallback, the beta feature that retries a refused request on another model, and that feature is not available on Microsoft Foundry. Its beta platforms are the Claude API and Claude Models on Google Cloud (Anthropic managed). To clear the error, drop `fallbacks` from the bot's Foundry requests and handle refusals with client-side fallback or a retry of your own.